**Q: What's the right order after interrupting a Claude Managed Agents session that has workflow runs open? I want to give the agent new instructions right away.**

Tool calls come first, the message second. The interrupt stops the agent's turn, but a thread belonging to a dynamic workflow run might still have a tool call waiting on your client, such as a custom tool call or a request for confirmation.

1. Answer every waiting call. Calls you no longer want can be cancelled: deny a confirmation, or return an error result for an allowed custom tool call.
2. Send your `user.message`.

The order matters because Managed Agents (beta) returns 400 for a `user.message` while the session is `idle` with `requires_action`. Async tools are the exception: with them, the message is usually accepted in that state.